The Microsoft 365 connector links Claude to four Microsoft services: SharePoint, OneDrive, Outlook, and Teams. Once it is connected, Claude can search that information, analyze it, and act on it, using the access that the person's own Microsoft 365 account already has. Every Claude plan offers the connector: Free, Pro, Max, Ultra, Team, and Enterprise. The requirements and the services reached depend on whether the Microsoft account is a work or school account or a personal one.